Why did one shopper's return ticket get the note "escalated to a person" twice? An online furniture store's support agent runs on Claude Managed Agents with async tools, and its backend escalates whenever an idle event shows a declined request.

A refusal, which is a safety classifier declining a request, ends the turn, and the `session.status_idle` event reports it. In a session that uses async tools, later `session.status_idle` events can repeat a refusal. A refusal seen in an idle event is therefore not necessarily a new one.

Detection stays the same: the turn is refused when `stop_reason.type` or `stop_details.type` is `refusal`, and either can be the only sign. The reaction is what needs to change. The store's backend can record that a ticket was already escalated and check that record before acting again. The script and thread rules for async tools govern these repeats.